Your library is a feature in the sidebar of Claude that keeps a user's chats and artifacts together. Its purpose, as the Claude changelog described it on December 14, 2026, is to let people get back to older chats and to their artifacts from one place. The feature replaced the sidebar's Artifacts row on Free, Pro, Max, and Ultra plans, on the web and Claude Desktop.